**Glossary: terms behind safe eager input streaming on the Claude API**

**Eager input streaming.** The field `eager_input_streaming: true` on a user-defined tool in a streamed request. Input fragments are sent as they are generated.

**`partial_json`.** The text fragments that a client accumulates into the tool input. In eager mode the total may end mid-parameter at `max_tokens`, or it may be invalid JSON as generated.

**Tolerant parser.** The partial-JSON parser with which the Python and TypeScript SDKs accumulate those fragments. It ends a string at an unescaped inner quote and drops trailing garbage, so malformed input frequently becomes a truncated object with no exception raised. The absence of an error proves nothing.

**The four safeguards.** Duties that every eager-streaming client keeps:
1. Validate the parsed input against the tool's schema before execution.
2. Execute only when `stop_reason == "tool_use"`.
3. Guard the exceptions that the SDKs raise for JSON they cannot parse at all.
4. On failure, return an error `tool_result` if the `tool_use` block is in hand, and re-issue the request if it is not.

**`stop_reason`.** The value that says why a response ended. It is the basis of the second safeguard.

**`refusal` and `schema_enforcement_failed`.** Stop reasons on which the client stops and runs no tool.

**`pause_turn`.** A stop reason on which the client continues the turn. Tools stay unexecuted here too.

**Error result.** A `tool_result` with `"is_error": true` that carries the raw bad input back to Claude so that it can try the call again.